A `marketplace.json` file behind authentication can still serve as a Claude Code plugin marketplace through a `url` source in `extraKnownMarketplaces`. Header values that last long enough to write down go in the optional `headers` field. Some values expire too quickly for that, so the entry can name a command that prints those headers. The field for the command is `headersHelper`, available from Claude Code v2.1.238 onward.